**Q: C# dev, short on time. How do I run Claude's tools to the end and write only the text of its reply to the console?**

Use the tool runner in the Claude C# SDK, a beta helper that handles the tool-call loop. `client.Beta.Messages.ToolRunner` takes a `MessageCreateParams` first and your tools second. `RunUntilDoneAsync()` gives the final message, and `TryPickText` succeeds for the text blocks in it. Here `getWeatherTool` and `calculateSumTool` are your existing tools:

```csharp
var client = new AnthropicClient();
var runner = client.Beta.Messages.ToolRunner(
    new MessageCreateParams
    {
        Model = Model.ClaudeOpus5_6,
        MaxTokens = 1024,
        Messages = [new BetaUserMessageParam { Content = "Weather in Paris? And 15 + 27?" }],
    },
    [getWeatherTool, calculateSumTool]
);

var finalMessage = await runner.RunUntilDoneAsync();
foreach (var block in finalMessage.Content)
{
    if (block.TryPickText(out var textBlock))
    {
        Console.WriteLine(textBlock.Text);
    }
}
```